# Troubleshooting: a Claude Code plugin won't enable or disable

The **Installed** tab of the `/plugin` panel in Claude Code normally lets you switch plugins on and off. When it doesn't, check these four causes.

**The plugin is listed at Managed scope.** Your organization installed it through managed settings. Enabling, disabling, and uninstalling are all unavailable for it on this tab.

**The plugin is synced from claude.ai and marked as required.** Plugins synced from your claude.ai account show up on the **Installed** tab in terminal sessions on Claude Code v2.1.273 or later. You can enable or disable them there, except when your organization marked the plugin as required. Removal is a separate matter: to remove a synced plugin, turn it off on claude.ai.

**Disable was refused.** A plugin can declare other plugins it depends on. If another enabled plugin still needs the one you named, Claude Code refuses to disable it. The output includes a chained command that disables both plugins in the right order, so run that command if you want both off.

**Enable failed and told you to install something.** Enabling a plugin also enables any of its dependencies that are installed but disabled. When a declared dependency isn't installed at all, the enable fails and the message tells you to install that dependency first. Install it, then enable the plugin again. Installation treats dependencies differently: installing a plugin from a marketplace also installs and enables its declared dependencies at the same scope, and the success message lists them.